**Q: We currently store our customers' Claude API keys. If we adopt linked billing, do we have to cut everyone over at once? And at what point is it safe to drop a key?**

No single cutover is required. You can keep offering customer API keys alongside linked billing and move customers at your own pace. Linked billing is the beta feature where a customer links its Claude Console organization by OAuth and you hold a connection ID in place of a key.

For each customer, follow this order:

1. Keep using the customer's API key until you've stored their connection ID.
2. Mark the customer's requests as customer-paid.
3. Delete the stored API key, and tell the customer that you deleted it.